**`archiveEmail` and `refreshInbox` in the newsletter action**

`context.archiveEmail(email.message_id)` archives one email, and the archive-old-newsletters action handler in the email-agent demo (`claude-agent-sdk-demos`, TypeScript) awaits it in a loop for every email its search found. The success result sets `refreshInbox: true` so the inbox refreshes, and its `data` reports `archivedCount`, `daysOld` and `sources`.

```typescript
let archived = 0;
for (const email of emails) {
  await context.archiveEmail(email.message_id);
  archived++;
}

return {
  success: true,
  message: `Archived ${archived} newsletters older than ${daysOld} days`,
  data: {
    archivedCount: archived,
    daysOld,
    sources: ["TechCrunch", "Morning Brew", "Hacker News"]
  },
  refreshInbox: true
};
```